Imperfect, unofficial evals still speed up agent development, as long as some version of these graded checks on agent runs is built from the very beginning. The idea that an eval has to be a perfect case is what makes some engineers apprehensive about writing them at all. Both observations appear in Anthropic's July 22, 2026 article on Outtake's Claude-based Recon Agent, where they are attributed to Jack Hayford, the engineering lead for Outtake's agent platform.